A survey analysis app tags free-text answers using structured outputs on the Claude API, which ask Claude for JSON matching a schema. Its developer has two assumptions baked in: the first content block always exists, and unusable replies are left out of the cost report.

Both break at `schema_enforcement_failed`, the stop reason that models later than Claude 5.5 can return when a response doesn't match the schema. In such a response `content` can be empty, so indexing into it is unsafe. Where content exists, the JSON can be cut short or missing altogether. The response is billed regardless.

The developer should check `stop_reason` before reading `content`, parse only at `end_turn`, and discard the failed response. The cost report should include these responses, since they are charged even though the app gets no tags from them.